The `documentation` skill of Anthropic's Engineering plugin names five trigger phrases in its description: "write docs for", "document this", "create a README", "write a runbook" and "onboarding guide". It also applies more broadly, whenever the user needs help with any form of technical writing. The description gives API docs, architecture docs and operational runbooks as examples of such writing.